A nightly job at a news organization pulls the member list from its Claude Enterprise organization. The administrator who created the job's credential is leaving on Friday, and the developer on call fears that the job will break on Saturday.

It will keep running. Admin API keys belong to the organization rather than to individual users, and a key created in claude.ai does not expire. Removing the administrator from the organization ends her own access but not the keys she created. Deprovisioning her through the identity provider has the same result.

A role downgrade changes nothing for the keys either: each one stays active with its original scopes. This also means that her departure does not retire the key, whose secret works for anyone holding a copy. Her offboarding should include creating a replacement, switching the job to it, and deleting the old key.